**Q: I'm hooking an MCP server up to an agent in Claude Managed Agents, and I can't tell where things go. Does the connection get listed along with the tools?**

The agent object keeps them in two separate arrays. MCP server connections belong in `mcp_servers`. The `tools` array is for tools, and it holds three kinds of entry: the agent toolset, the MCP toolset and custom tools. So MCP shows up in both places with different roles: the server connection goes in `mcp_servers`, and the MCP toolset goes in `tools`. Both arrays are optional top-level fields on the agent, the persisted configuration you create at `/v1/agents`. An agent can be created with neither, since only `name` and `model` are required.